A three-person team building a desktop tutoring app wants live video on Windows, and its members disagree on the user interface. One writes C++ and the other two write C#. They need to know what each choice will demand before they commit.

The UI Integration Guide for Zoom Video SDK Windows compares their options. It belongs to the video-sdk skill of the partner-built Zoom plugin in the anthropics/knowledge-work-plugins GitHub repository, and it covers three approaches:

1. **Win32 (native C++)** uses the SDK directly, with no wrapper.
2. **WinForms (C# .NET)** requires a C++/CLI wrapper, a bridge between managed C# code and the native SDK.
3. **WPF (C# .NET)** requires the same C++/CLI wrapper plus BitmapSource conversion.

The C++ developer's route therefore has no bridging layer. Either C# route adds the wrapper, and WPF adds a conversion step on top of it.